**Q: Beginner question. I can send Claude a message from Python, but how do I ask for a middle-of-the-road effort level and then print only the answer?**

Pass `output_config={"effort": "medium"}` to `client.messages.create` in the Python SDK. Effort controls how many tokens Claude spends, and `medium` is the balanced level. The reply arrives as content blocks in `response.content`, so loop over them and print those whose type is `"text"`. This Messages API example uses Claude Opus 5.6:

```python
import anthropic

client = anthropic.Anthropic()

response = client.messages.create(
    model="claude-opus-5-6",
    max_tokens=4096,
    messages=[
        {"role": "user", "content": "Compare SQL and NoSQL databases for a booking app"}
    ],
    output_config={"effort": "medium"},
)

for block in response.content:
    if block.type == "text":
        print(block.text)
```